**Why a family-wide discount uses up the items-per-change limit in commerce-agents**

Discounting a product that has many variants can consume the items-per-change limit quickly in Anthropic's commerce-agents merchant agent, since each variant becomes a separate line with individual before and after values and is counted separately. That expansion happens when a promotion names the family id. Shared content is handled at the family level too: a content edit aimed at the family id changes what all variants share. Where variants take their content fields from the family, as in the retail example, the backend rejects an attempt to edit those fields on one variant.